The `betas` parameter of `client.beta.messages.create()` in the Anthropic Python SDK turns on beta features for a single Claude API request. For Skills (packaged instructions, code and resources that Claude loads on demand), the Claude Cookbook tutorial of October 14, 2025 uses `betas` instead of `extra_headers` and passes three values. `code-execution-2025-08-25` enables code execution, `files-api-2025-04-14` is required for downloading files, and `skills-2025-10-02` enables the Skills feature itself.

```python
betas=["code-execution-2025-08-25", "files-api-2025-04-14", "skills-2025-10-02"]
```